**Q: Claude won't send a message to my Claude Code session on another computer. I'm signed in to claude.ai on this machine, so I assumed that was enough. I also have an API key set up.**

The combination is the likely cause. Claude Code 2.1.326 (November 16, 2026) changed Claude's messages to a session on another machine so that they are refused when your session uses one of these beside a saved claude.ai login:

- an API key
- an auth token
- a profile
- a workload identity

Having the claude.ai login saved does not get around this. If your session uses the API key while that login is also saved, the message to the other machine is refused. Check which of these credentials your session is using.